**When Files and Skills reached general availability in the Python SDK**

Developers checking when the Files API and the Skills API became generally available in the Anthropic Python SDK, or when the computer use toolset and the browser use toolset first appeared there, are looking for a single release. Both the GA announcement and the two toolsets came on 2026-08-19, in version 0.124.0.